**Credentials and consent: managing user profiles inside the cloud platform's own organization**

Two cloud platforms let a developer create user profiles, the records that attribute Claude requests to end customers, in the organization that already exists on that platform. They are Claude Platform on AWS and Claude Models on Google Cloud (Anthropic managed). Neither requires a link first, provided that the same organization created the profiles whose IDs it sends. Profiles created by another organization fall outside that rule.

The two platforms differ in how the management calls authenticate.

On Claude Platform on AWS, calls go to that platform's base URL and use that platform's authentication. The principal making them needs the user profile IAM actions. One limit matters for anyone reading profile state there: the enforcement fields don't always report restrictions and bans, so an empty-looking result is not proof that none exists.

On Claude Models on Google Cloud (Anthropic managed), the calls authenticate with Google Cloud credentials rather than an API key. They can go through the latest version of the SDK client for that platform or to the organization-level base URL.

Once a profile exists, the request path is alike on both. The developer passes the ID in the SDK's user profile argument, which sets the `anthropic-user-profile-id` header.

The platforms also share one step for businesses that offer zero data retention (ZDR) to end customers. On either one, the business accepts the **Platform Zero Data Retention terms**, and the place to accept them is the Verification Portal.